**`externalKeys.create`, `externalKeys.update` and `externalKeys.delete`**

`externalKeys.create`, `externalKeys.update` and `externalKeys.delete` are the IAM permissions that alter encryption key registrations on Claude Models on Google Cloud (Anthropic managed). Each maps to one route, shown here in the same order:

```
POST   /v1/organizations/external_keys
POST   /v1/organizations/external_keys/{external_key_id}
DELETE /v1/organizations/external_keys/{external_key_id}
```

The first route adds a registration, the second modifies an existing one, and the third removes it. `roles/claude.user` and `roles/claude.viewer` cannot call any of them, while `roles/claude.admin` can call all three.